In the US it is the state bar; in England & Wales, the SRA or Bar Standards Board; in Scotland, Northern Ireland, Ireland, Canada or Australia, the Law Society; anywhere else, the jurisdiction's equivalent. These are the professional regulators that a non-lawyer is told to contact for a referral service when looking for an attorney, solicitor, barrister or other authorised legal professional to review a board consent. The list closes the non-lawyer message at Step 4.5 of `/written-consent`, a skill in Anthropic's claude-for-legal corporate-legal plugin.